**How to Research Before Rating a Finding in a Launch Review**

The Eight-Category Launch Review Framework, part of the launch-review skill in Anthropic's Product Counsel plugin (product-legal), keeps its categories stable while letting severity vary. These steps follow its instructions for the regulatory and privacy categories.

1. **Test the skip conditions.** The regulatory / sector-specific category drops out when users, sectors and jurisdictions match the existing product. Privacy drops out when no data changes, as in pure UI work or pure infra without new logging.
2. **Map the regulatory scope.** Ask whether the launch touches a regulated sector (health, financial services, children and students, insurance, telecommunications, employment and advertising are the examples given), audience or jurisdiction (US federal, US state, EU, UK, other regions reached). Consider accessibility and export controls where relevant.
3. **Cite and verify.** Use the controlling primary sources and confirm they are current, since these regimes change frequently.
4. **Look for the common regulatory findings.** They are entry into a regulated sector without the required contracts, controls and disclosures; a feature a regulated audience such as children could use without the required protections; and international expansion into a jurisdiction with localization, licensing or notice requirements.
5. **Trace the data.** For new collection, purpose or sharing, note what data is touched, whether it is new, whether the current privacy policy covers the purpose, and whether a new third party sees it. Research the affected users' privacy regimes before deciding on notice, consent or assessment; the privacy-legal plugin's PIA skill lists common findings.
6. **Rate last.** "Needs work" versus "Blocker" turns on jurisdictions, sector regimes and the company's calibration in `~/.claude/plugins/config/claude-for-legal/product-legal/CLAUDE.md`, so research comes before any conclusion that a fact pattern is or isn't a problem.